Client-level refusal fallback in the Anthropic C# SDK has two parts: configuration on the client and state for each conversation. The state is built with `BetaFallbackState.Create()` and scoped by a `using` statement:

```csharp
var fallbackState = BetaFallbackState.Create();
using (fallbackState.Use()) { ... }
```

The configuration names the model to fall back to after a refusal, here `claude-opus-4-8`. It is held by `BetaRefusalFallbackHandler`, a beta class found in `Anthropic.Helpers` and placed in the client's `Handlers`:

```csharp
new AnthropicClient { Handlers = [new BetaRefusalFallbackHandler { Fallbacks = [new("claude-opus-4-8")] }] }
```